The statistical-analysis skill in Anthropic's Data Analyst plugin states in its description the situations it is meant for. The wording is: "Use when analyzing distributions, testing for significance, detecting anomalies, computing correlations, or interpreting statistical results." The same description opens by saying that the skill applies statistical methods including descriptive stats, trend analysis, outlier detection and hypothesis testing. The plugin is published in the knowledge-work-plugins repository on GitHub.